**Q: The logs from my Claude coding agent read beautifully, with a clear plan, careful steps and "all tests green" at the end. If a judge model rates those logs highly, is that a good eval score?**

It is a score for the write-up. A transcript is the agent's narration of what it did, so an LLM judge (a model asked to score output) that reads it is grading the story, and the code itself goes unexamined. When you evaluate an agent that acts on an environment, run each task in a disposable workspace and let the agent finish. Then use a program to score what it left behind, for example by running the tests yourself and confirming that the expected files exist. The end state of the environment is the answer being graded.